**Q: I was told that upgrading to a paid Claude subscription means my scripts can call the API as part of the same bill. True?**

No, that's a mix-up between two products. A paid Claude subscription enhances your chat experience with Claude, through features like more usage and priority access during high-traffic periods. The Claude API, which your scripts would call, is billed separately from that subscription. API keys come from the Claude Console, Anthropic's developer platform, and you set up Console access apart from the subscription. What you heard may have come from the fact that Claude Max, Ultra, and Team plans include monthly credits for the Claude API. Those credits don't change the fact that the API has its own billing.